Client satisfaction scores went up 35 to 40 percent on a specific set of accounts: those managed jointly by agents built on the Claude Agent SDK and by human teams who review, approve and carry out what the agents recommend. Structured client feedback cycles were the means of measurement. The figure describes hybrid-managed accounts at JAKALA, a data and AI company based in Milan, as reported in the company's case study published by Anthropic.